After looking up a Claude Managed Agents agent in Terraform, a configuration can read its `id`, `name`, `description` and `system`, the time fields `created_at`, `updated_at` and `archived_at`, and the nested `model`, `multiagent` and `execution_identity`. It can also read `metadata` as a Map of String and the attribute lists `tools`, `skills` and `mcp_servers`. All of these are read-only attributes of the `anthropic_beta_agent` data source in the Anthropic provider.

```hcl
output "agent_metadata" {
  value = data.anthropic_beta_agent.example.metadata
}
```